The streaming manual loop is the Anthropic TypeScript SDK pattern for running a Claude API agentic loop with streamed output. It combines three parts: `stream()`, which starts a streamed request, `finalMessage()`, which returns the complete `Anthropic.Message` for it, and a tool-use loop written by the developer around those two calls. The streaming part looks like this, with the tool definitions and loop logic left out:

```typescript
const stream = client.messages.stream({
  model: "claude-opus-5-6",
  max_tokens: 64000,
  messages,
});
const message = await stream.finalMessage();
```